A backend engineer named Tomasz lives in his terminal. His company already runs its own code search service, and he wonders which of its abilities he could reach from a Claude Code session instead of opening another window.

Since that service is Sourcegraph, the Sourcegraph plugin for Claude Code answers the question. The plugin connects to the user's Sourcegraph instance via MCP, and through that connection Tomasz gets these capabilities without leaving the terminal:

- semantic search
- keyword/regex search
- commit and diff history
- symbol navigation
- reference tracing
- Sourcegraph's Deep Search

Because the plugin talks to his own instance, Tomasz supplies the connection details through two environment variables, `SOURCEGRAPH_ENDPOINT` and `SOURCEGRAPH_ACCESS_TOKEN`. He can then ask for something like "Trace where the UserSession type is defined and list every file that references it."